**Four misconceptions about unreadable flagged messages**

These corrections apply to the Safety Cases API and to message reads, its requests to read a flagged message.

*"The deadline waits until the API works."* It doesn't. A Safety Case has 7 days for a response, and that holds whether you examined the message through a Transcript in your Case bucket or through your own logs.

*"A 503 always clears if I keep retrying."* Retrying later is the correct first move for a 429 or a 503. A message read that keeps returning 503 needs more: if the workspace has a customer-managed key, check that key, and if the message is still unreadable, investigate it another way. On Claude Platform on AWS and Claude Models on Google Cloud (Anthropic managed), message reads also have a rate limit to stay within.

*"Once the workspace uses a safety data bucket, older messages are readable too."* A message sent before the workspace started using its safety data bucket may stay out of reach. On Claude Platform on AWS and Claude Models on Google Cloud (Anthropic managed), such a message is a possible cause of a lasting 404. On Claude Platform on AWS, it can also keep producing 503.

*"If the read returns a response, I have the text."* A message read can return no content. When Anthropic can't return the text, `details.content` is `null`, and `details.model` can be `null` alongside it. Your own logs are the way to investigate that message, which is why logging message IDs matters.